To save storage, a script at a data center colocation provider deletes each customer contract from the review queue once an attorney has rewritten Claude's summary. Only the polished rewrite survives. Now the team wants to use those rewrites to train Claude, and a developer wonders whether they are enough.

They are half of what is needed. For fine-tuning, meaning training Claude on a custom dataset for a specific use case, the dataset should include the original legal documents alongside the corrected summaries. Having the two together is how Claude learns the behavior the team wants.

The developer's fix is to recover the contract behind every rewrite and change the script so that future corrections stay attached to their originals. The entries should be problematic examples, the ones where Claude's summary fell short. Fine-tuning is currently available only through Amazon Bedrock.